**Symptom guide: when the `ant beta:sessions connect` terminal view looks wrong**

The terminal view of `ant beta:sessions connect` follows a Claude Managed Agents session live. Several behaviors that look like faults are part of how it works.

| What you notice | Why it happens | What to do |
| --- | --- | --- |
| The view stopped following new activity after you reread something. | Scrolling up pauses following. Page Up and Page Down are the scroll keys. | Press End to resume. |
| Tool calls show a duration and an outcome, but no inputs or results. | Tool inputs and results, token usage, and status events are detail that can be hidden. | Press Ctrl+O, or connect with `--verbose` (`-v`) to begin with detail shown. |
| The input line now reads **Allow tool call?** | A tool call is waiting for approval, either under an `always_ask` policy or under `auto` when the server reaches no determination. | Select **Yes**, **No**, or **No, and tell the agent why**. |
| You can read the transcript but can't send anything. | The session is `terminated` or deleted. | Nothing can be sent from this view, which is read-only for such sessions. |
| A delegated agent's own thread is missing. | In a multiagent session, the terminal view follows the primary thread only. | Reconnect with `--web`, whose browser viewer follows every thread. |

Two rows need a further note. For the approval prompt, the CLI sends your selection as a `user.tool_confirmation` event, and a reason you type travels as that event's `deny_message`. For multiagent sessions, the primary thread still includes the messages passed between the agent the session runs and the agents it delegates to.

When a session merely seems quiet, read the status bar, which reports running, idle, or waiting for your approval.